Marta is building a dashboard of blocked prompts from her company's Claude apps gateway logs and needs to know what each record contains. Her data is the `guardrail.trace` audit event, written when a Bedrock upstream sets `guardrail_trace: true` on a gateway server running Claude Code v2.1.314 or later.

Each event holds `request_id`, the developer's `sub` and `email`, the `upstream` the reply came from, the guardrail's `action` (such as `INTERVENED`), and `filters`. That list is empty when AWS sends no filter detail.

An entry in `filters` has `side` (`input` or `output`), `guardrail` (the guardrail's ID), and `policy`, the Bedrock policy and list, such as `contentPolicy.filters` or `sensitiveInformationPolicy.piiEntities`. Her parser should treat further fields as optional, because an entry can also carry ones such as `action`, `name`, `type`, `confidence`, `filterStrength`, `score`, and `threshold`.